**Deciding which instructions belong on a server**

Yuki maintains a Model Context Protocol (MCP) server that specializes in document operations for a translation agency. Colleagues have sent her a wish list of ready-made instructions for Claude: reformat a file in markdown, plan the office party, suggest lunch spots. Most are untested first drafts, and she must choose what to ship.

These would be MCP prompts, pre-built instructions that clients use instead of writing their own. Prompts on an MCP server should be high quality, well tested and relevant to the server's overall purpose. A formatting prompt suits a server built around document operations, so it makes the list, while party planning and lunch ideas fall outside that purpose. Yuki refines the formatting draft and tests it in the Prompts tab of the MCP Inspector before her colleagues see it.